**`removeprefix` and `removesuffix` as a code-fence cleanup**

The chain of `removeprefix` and `removesuffix` calls at the end of `ask_claude`, the Python helper in the Claude Cookbook SQL notebook, removes a Markdown code fence from generated SQL. It drops an opening fence labeled `sql`, then a plain opening fence, then a closing fence, and finally leftover whitespace. The step is there in case `claude-opus-5-5` adds a fence even though the prompt says "Do not wrap it in a code block."

````python
return sql.removeprefix("```sql").removeprefix("```").removesuffix("```").strip()
````